Your first try at creating a plugin through Claude Platform's Plugins API returned a `5xx`, so you sent the request a second time, and now you want to know whether it is reasonable to continue. One outcome lets you proceed directly with the response in hand, on the grounds that the earlier try almost certainly left nothing stored. That outcome is a successful response to the repeated Create a plugin call. A `409 plugin_name_taken` would instead require checking the existing plugin.